Consider an application that answers a tool call by querying its database. Claude receives the schema that describes the tool, and later it receives the result that the application sends back. The function that performs the query is not among the things that the model receives. This holds for user-defined tools on the Claude API in general, where the implementation stays with the application.